Building on Managed Agents in Google Cloud with reasoning between tool calls points to one of the two offerings. The Google-managed one, Claude Models on Google Cloud (Google managed), shows interleaved thinking for the Messages API alone. Entries for both Managed Agents and the Messages API appear on the other offering, Claude Models on Google Cloud (Anthropic managed).